A code-review agent in Claude Managed Agents gets access to a repository's code by having the repo mounted when its session starts. Create the agent first, then send `POST /v1/sessions` (with `anthropic-beta: managed-agents-2026-04-01`) and describe the repo in the session's `resources` array. For example, reviewing `feature-branch` of `https://github.com/owner/repo` at `/workspace/repo` takes one entry whose type is `github_repository`.

```json
"resources": [
  {
    "type": "github_repository",
    "url": "https://github.com/owner/repo",
    "mount_path": "/workspace/repo",
    "authorization_token": "ghp_...",
    "checkout": { "type": "branch", "name": "feature-branch" }
  }
]
```